**Q: I'm new to this role and we have no AI policy, no impact assessment, nothing written down. My guess is that the ai-governance-legal setup interview is still worth running. Am I right?**

Yes. The cold-start-interview skill of the AI Governance plugin, in Anthropic's claude-for-legal repository, tells Claude not to skip the "I have nothing" path for teams without documents. Its reasoning is that some of the best-run teams haven't documented anything yet and that the interview still has value. One condition comes with it. The practice profile, the config file that the interview writes and the plugin's other skills read, must make clear which sections come from positions you stated and which come from documents that were reviewed.